Environments in Claude Managed Agents (beta) answer the question of where sessions, the running agent instances, execute. There are two options:

- **Cloud sandbox:** managed by Anthropic, secure, and supplied with preinstalled packages and network access.
- **Self-hosted sandbox:** placed on infrastructure you control, and suited to compliance or data-residency requirements.

An environment is created before a session starts, and the session then references it.